**`TRACE` and `TRACK` requests in srt**

`TRACE` and `TRACK` requests are answered 405 by the Anthropic Sandbox Runtime (srt) proxy while the `filterRequest` callback is set, before that callback is asked. This applies on plain HTTP and inside a terminated tunnel, and refusals are recorded as violations. The reason is that their response would echo back to the client a header the decision set. For `TRACK`, the runtime often acts first: Node's and Bun 1.4's HTTP parsers answer it 400 before the proxy sees it, and under Bun 1.3 the connection is closed without an answer.